A developer prototyping a car insurance comparison chat wrote a placeholder, `get_quote(brand, model, yr, miles, age)`, and Python rejects the call as soon as Claude's arguments are passed in as keywords.

The names are the problem. With client-side tool use on the Claude API, Claude's arguments arrive in `tool_use.input` under the property names from the tool's `input_schema`. Anthropic's Python support chatbot for `claude-opus-5-6` gives the function exactly those names (`make`, `model`, `year`, `mileage`, `driver_age`), so the input unpacks directly:

```python
import time

def get_quote(make, model, year, mileage, driver_age):
    """Returns the premium per month in USD"""
    time.sleep(1)
    return 100
```

```python
func_params = tool_use.input
premium = get_quote(**func_params)
```

This function is only a stub. It simulates a one-second delay and always returns 100, meaning USD per month, whatever the vehicle. A real version can call an HTTP endpoint or a database to get the quote.